**Streaming plus structured outputs, Claude Java SDK. Which class gathers the pieces, and which call gives me my typed object?**

`MessageAccumulator` gathers them, and `MessageAccumulator.message(Class<T>)` gets you to the typed result.

A streamed response arrives in stream events, and the JSON can be deserialized only after the full response has been accumulated. So the work has two stages. While the stream runs, use `MessageAccumulator` to collect the JSON strings from it. When accumulation is complete, call `message(Class<T>)` with your schema class. That call converts the accumulated `Message` into a `StructuredMessage`, which deserializes the JSON into your Java class automatically.